**`CLAUDE_CODE_AUTO_MODE_MODEL` in Claude Code**

`CLAUDE_CODE_AUTO_MODE_MODEL` is an environment variable that Claude Code 2.1.302 (October 16, 2026) added. It chooses the model used by the client-side classifier in auto mode, the permission mode in which a classifier checks tool calls. Its reach is limited to the client side: setting it does not change the model for server-side auto mode.